**Can one directory group get its own connectors?**

*In Claude for Government we want a connector for just one directory group, and a different setup for another connector that the group inherits. Who can do that, and is it recorded anywhere?*

Tenant admins and organization owners can do both from the Group configuration pages. Claude for Government release 2026.08.26.1 added connector management there, letting those roles add connectors for one directory group or override the ones the group inherits. As for a record, these changes appear as new activity types in the Compliance API feed, so you can see group connector changes by reading that feed.